**Claude returned `start_block_index: 0` and `end_block_index: 1`, so I highlighted the first two blocks in my UI. Users say the second one is unrelated. Is the citation wrong?**

The citation is fine; the range covers one block. These fields belong to a `content_block_location` citation, which the Claude Messages API returns for custom content documents, where you provide the text blocks. Counting for `start_block_index` begins at 0, and `end_block_index` is exclusive, so the block at the end position isn't included. A range of 0 to 1 refers to the first block alone. Python slicing follows the same rule, so with the citation as a dictionary and `blocks` as the list you sent:

```python
cited = blocks[citation["start_block_index"]:citation["end_block_index"]]
```